Bucket providers for Enterprise Frontier Safeguards (EFS, in beta) customer-owned storage depend on where you use Claude:

- **Claude Platform** (the Claude API, set up in the Claude Console): Amazon S3 or Google Cloud Storage.
- **Claude Platform on AWS:** Amazon S3.
- **Claude Models on Google Cloud (Anthropic managed):** Google Cloud Storage.

Of these three, Claude Platform is the one that supports both providers.